What matters for memory stores in a cloud sandbox with `limited` networking is the route by which they are used. Changing a store with a Claude API call from sandbox code can be rejected, since API calls are the only thing the memory store restrictions cover. The other route isn't covered, so mounted memory stores continue to work in Claude Managed Agents (beta).